**The `inference.provider` setting**

`inference.provider` selects where a self-hosted Claude Managed Agents server sends model calls and how it authenticates. It takes five values.

| Value | Destination | Credential |
| --- | --- | --- |
| `anthropic` (default) | The Claude API | `ANTHROPIC_API_KEY` |
| `bedrock` | Amazon Bedrock | Your AWS credential |
| `vertex` | Claude Models on Google Cloud (Google managed) | Google Application Default Credentials |
| `foundry` | Microsoft Foundry | A Foundry API key, or Microsoft Entra ID |
| `gateway` | A model gateway that you run | A key or token that the gateway accepts |